# Troubleshooting: 400 errors and missing early turns in Claude Compliance API local session messages

These entries apply to `GET /v1/compliance/apps/sessions/local/{local_session_id}/messages`, the Claude Compliance API endpoint that reads a local session's transcript page by page.

**A 400 appears on a very large session.** Some pages of such sessions are too large to read. This happens far more often with `order=desc`, and sending the request again does not help. Start over oldest first: omit both `order` and `page`, since `asc` is the default, and then pass each response's `next_page` value as `page`. In the rare case that an oldest-first page returns the same 400, contact Anthropic support and quote the `request-id` response header.

**A 400 appears when resuming with a saved cursor.** Check when the walk began. Its first page fixes the retention boundary, the point at or before which turns are no longer returned, and the API honors that fixed boundary for 24 hours. Older cursors get an explicit 400. Begin a new walk, which reads under the current boundary.

**The start of the conversation is missing.** Retention is enforced at read time, so turns at or before the child organization's retention boundary never come back. When a session straddles the boundary, a single leading `content_unavailable` placeholder with `reason: "retention_elapsed"` stands in for those turns.

**Only 100 messages came back.** That is the default `limit`. Raise it as far as 1000 (the minimum is 1), or follow `next_page`.

**Code that decodes the page token stopped working.** The token is opaque and its format may change without notice. Store it and send it back unmodified.